Among the tools listed for agri-mcp.tcit.cl, the Claude marketplace connector for the AGRI farm-management platform, three are named for actions other than creating or deleting records:

```
agri_adjust_inventory
agri_authorize_purchase_order
agri_confirm_tasks
```

The first adjusts stock, the second authorizes a purchase order, and the third confirms tasks in AGRI. Like the connector's other actions, they run with the permissions of the connected user.